**Does an organization have to enable remote MCP servers first?**

No opt-in is needed at the organization level, since the switch that controls remote Model Context Protocol (MCP) access starts out enabled. An organization admin who wants the opposite opens the **Capabilities** page of the Claude Console and turns off **Allow access to the MCP connector**, allowing as much as one hour for the change to take hold. The switch exists on Claude Models on Google Cloud (Anthropic managed), Claude Platform on AWS and the Claude API. Microsoft Foundry supports the beta MCP connector but is not among the platforms with this setting.